**The saved copy of a moved or added chat**

The chat copy is what Claude Code saves on your computer when a claude.ai chat is moved or added to a session in the Claude Desktop Code tab. Later sessions can read it, and it can include the chat's files and tool results. Deleting the chat leaves the copy, and an organization's custom data retention period for chats doesn't apply to it. To remove it, delete the session, also on claude.ai/code if it's listed there. Other copies may remain, and Anthropic also keeps a copy of the session.